**Lost network or WSL sessions after a one-key MDM profile**

Shell commands in Claude Desktop on 3P can lose their network connection until the user lists hosts in Setup, and WSL sessions can come to require a machine-wide `disableWslSessions` value of `false`. Both effects follow from the device being marked as managed by an MDM profile that holds a single download setting. Putting `allowedEgressHosts` in the same profile has a cost, because it would replace the user's configuration. The key that marks the device as managed when set alone is `remoteFileDownloads`, which governs downloads from SSH hosts and WSL in Code.